**Q: I assume `k12-lesson-plan-creation` writes a full paragraph for each group's supports, one after the other. Correct?**

It does not. The skill's output contract, in Anthropic's repository anthropics/k12-teacher-skills, treats these as parallel variants, meaning versions of the same thing for different groups, phases or tiers. Per-group supports, per-phase differentiation and tiered look-fors are the cases it names. The contract requires them to sit side by side so that a teacher can compare them, at about 25 words or fewer each. Back-to-back multi-sentence paragraphs are ruled out for these variants. This is one of the brevity rules, which are hard requirements for every document in the lesson package.